**Annotated request: a Claude library assistant with every cache breakpoint labeled (Python SDK)**

This Messages API call marks four blocks with `cache_control`. Each mark is a prompt cache breakpoint that ends one cached segment, and four is the number available. The short strings stand in for long content.

```python
client = anthropic.Anthropic()

response = client.messages.create(
    model="claude-opus-5-6",
    max_tokens=1024,
    tools=[
        {
            "name": "search_books",
            "description": "Search the library catalog",
            "input_schema": {
                "type": "object",
                "properties": {"query": {"type": "string"}},
                "required": ["query"],
            },
        },
        {
            "name": "get_book",
            "description": "Retrieve a book record by ID",
            "input_schema": {
                "type": "object",
                "properties": {"book_id": {"type": "string"}},
                "required": ["book_id"],
            },
            "cache_control": {"type": "ephemeral"},  # 1
        },
    ],
    system=[
        {"type": "text", "text": "...static instructions", "cache_control": {"type": "ephemeral"}},  # 2
        {"type": "text", "text": "...reading guides", "cache_control": {"type": "ephemeral"}},  # 3
    ],
    messages=[
        {"role": "user", "content": "Find books on beekeeping."},
        {"role": "assistant", "content": [
            {"type": "tool_use", "id": "tool_1", "name": "search_books", "input": {"query": "beekeeping"}}
        ]},
        {"role": "user", "content": [
            {"type": "tool_result", "tool_use_id": "tool_1", "content": "Found 2 books"}
        ]},
        {"role": "assistant", "content": [{"type": "text", "text": "I found 2 books."}]},
        {"role": "user", "content": [
            {"type": "text", "text": "Which suits a beginner?", "cache_control": {"type": "ephemeral"}}  # 4
        ]},
    ],
)
```

**Mark 1, tools cache.** It sits on `get_book`, the last tool, and caches `search_books` as well.

**Mark 2, reusable instructions cache.** It holds the static instructions, which rarely change between requests.

**Mark 3, RAG context cache.** It holds the retrieved knowledge base documents, here the reading guides.

**Mark 4, conversation history cache.** Placed on the final user message's text block, it caches the exchange incrementally, taking in the unmarked `tool_use` and `tool_result` turns above it.

When this is the first request, nothing is found in the cache. The usage shows 0 for `cache_read_input_tokens`, and `cache_creation_input_tokens` totals the tools, instructions, guides and conversation. If the patron's next question is appended and no earlier content is altered, all four segments are reused.